`inference_geo` is an optional body parameter of the Claude Messages API (`POST /v1/messages`), and its value is a string or `null`. It specifies the geographic region in which inference for that request is processed. A request that does not specify it falls back to a setting of the workspace: the workspace's `default_inference_geo` is used as the region.